**Pin origin and administrator saves**

The origin of a pin, either the Claude Enterprise Plugins API or claude.ai, affects what happens when an administrator saves a new version of a pinned organization-owned plugin in claude.ai.

* Last set through the API: the save is stored and is not served until someone chooses it.
* Last set in claude.ai, where the previous newest version was served or waiting for its content scan: the save might become the served version with nobody choosing it, and `served_version_pinned` remains `true`.
* Last set in claude.ai, where the previous newest version was something else, such as an unserved upload: the save is stored and not served until chosen.